A design studio keeps its team documents in Notion, and its founder wants each monthly report to land there instead of as a web page. A colleague would rather have it in Canva.

The report-builder skill in Anthropic's Small Business plugin follows the owner's stored output preference. When that preference is docx, md, notion or canva, Claude delivers the same report content in that form. Docx and md produce a DOCX or markdown file. Notion produces a page created through the connector, at a named destination, never overwriting. Canva produces a Canva Doc through the Canva connector, a new design on each run, named with the date, with tables turned into lists.

If Notion or Canva isn't connected, the skill falls back to the visual HTML artifact and says that this is the reason. The XLSX workbook still ships alongside.